Grace runs the backend for a volunteer-scheduling app that people use through a Claude connector. First-time sign-in works. Returning users sometimes see "Authorization with the MCP server failed," and she finds that her login service answers renewal attempts on lapsed sessions with an error label she made up herself.

Refresh failures are one of the most common causes of that message in Claude, on claude.ai or in the desktop app. A refresh token is the OAuth credential used to get a new access token. When one expires, the authorization server behind an MCP connector should respond with RFC 6749-compliant error codes, meaning the codes defined in that OAuth standard.

Grace should find the code path in her authorization server that handles an expired refresh token and replace her custom label with the matching RFC 6749 error code.